**The `source` type of a marketplace plugin entry**

Inside a Claude Code `marketplace.json`, a plugin entry's `source` object declares a type, such as `github`, `npm` or `archive`, that tells Claude Code how to fetch the plugin. Only the supported plugin source types are accepted. An entry naming any other type fails `claude plugin validate` with an error, printed as `plugins.i.source: Invalid input`, where `i` is the entry's index. Unknown keys are treated more leniently: those only draw a warning and are ignored at load time.